A webhook that answers late, or code with no guard for an already active session, is where to look when a Zoom RTMS integration produces duplicate streams. The opposite symptom, receiving no media whatsoever, leads to two other suspects: the webhook route is wrong, or the lifecycle event never arrived. Both pairings belong to the Fast Decision Tree, step 8 of the RTMS 5-Minute Preflight Runbook in the partner-built Zoom plugin for Claude.